A drone-survey platform stitches aerial tiles for hours with nobody touching it. Then the job goes idle, out of retries, with work still open. An operator sends a message, and everything open is ended.

The platform runs a Claude Managed Agents session (beta, header `managed-agents-2026-04-01`) with async tools, and the stitching jobs are scripts that act through calls. An `exhausted` error is a `session.error` event whose `retry_status` has the type `exhausted`. One from outside a model request can come after the server resumes its work on a `running` thread.

In that case the idle event has `retries_exhausted` although scripts are open. The server ends every one of them the next time the thread runs, even those that wait on the developer. Their calls are closed with `is_error` set to `true`, and answering a closed call has no effect on it.